A sales dashboard in Python uses Claude Sonnet 4.6 with a set reasoning budget. The developer wants reasoning between function calls, plus a console trace separating thoughts, calls and answers.

Thinking between tool calls is interleaved thinking. With manual extended thinking (`type: "enabled"` plus `budget_tokens`), the Anthropic Python SDK requests it through `client.beta.messages.create`, passing the beta header's name in `betas`. The header works on Claude Sonnet 4.6 but is deprecated there. For the trace, each block's `type` says which fields to read. Here `calculator_tool` and `database_tool` are tool definitions.

```python
response = client.beta.messages.create(
    model="claude-sonnet-4-6",
    max_tokens=16000,
    thinking={"type": "enabled", "budget_tokens": 10000},
    tools=[calculator_tool, database_tool],
    messages=[{"role": "user", "content": "Total revenue for 150 units at $50 each?"}],
    betas=["interleaved-thinking-2025-05-14"],
)

for block in response.content:
    match block.type:
        case "thinking":
            print(f"Thinking: {block.thinking}")
        case "tool_use":
            print(f"Tool call: {block.name}({block.input})")
        case "text":
            print(f"Response: {block.text}")
```